**The connection dropped while creating an agent. Does an error mean nothing was created?**

*New to the Claude API. My Go program called `client.Beta.Agents.New()`, got a non-nil `err`, and I took that as proof the agent doesn't exist.*

An error isn't proof. If the connection dropped or timed out after the Anthropic Go SDK had sent the request, the API might have created the agent even though your program never received a success response. The same uncertainty follows a server error.

The SDK doesn't retry some create methods, including this one, in those situations, and returns the error to you instead. Before calling the method a second time, check whether the resource already exists. Repeating the call without that check could leave you with a duplicate.